**`issuance_path`**

`issuance_path` is a field on the Compliance API activity `ccr_agent_proxy_anthropic_oidc_token_minted`, which `GET /v1/compliance/activities` returns when the Claude Code agent proxy mints a short-lived identity token for an anthropic_oidc credential. It says which record of the issuance a given event is. Four values exist: `"broker_report"`, `"direct"`, `"proxy_record"` and `"unspecified"`. The value `"unspecified"` is what events carry when they were published before the field existed.